**Q: We're on Claude Platform on AWS. What goes in `external_key_id` for a KMS key, and does it matter which Region or account the key is in?**

On Claude Platform on AWS, the `external_key_id` value for an AWS KMS key is the key's ARN. The field selects the customer-managed encryption key (CMEK) for a Workspace in the beta Create Workspace endpoint (`POST /v1/organizations/workspaces`), and CMEK must be enabled for your organization.

Region and account both matter. Your organization's own key must be a single-Region key in the same Region as the Workspace. If that key is outside the Workspace's AWS account, it can be attached only by updating an active Workspace, so create the Workspace first and attach the key in an update. The field is write-once, and an attached key cannot be detached or replaced.